A small nonprofit building mapping software wants an unattended agent to read widely each week, and its treasurer asks for a ceiling on spending. The developer opens an example, sees the number 500 beside USD, and assumes the cap is five hundred dollars.

It is five dollars. A Claude Managed Agents deployment limits spending with a `budget` block of `type: limit`, which contains `max_list_cost` with a `currency` and an `amount`. The amount is a string expressed in cents. The Field monitor quickstart's weekly deployment sets it this way:

```yaml
budget:
  type: limit
  max_list_cost:
    currency: USD
    amount: "500"
```

With `currency: USD`, the quoted value `"500"` is 500 cents, or $5. If the treasurer approves $20, the developer writes `amount: "2000"`, keeping the quotation marks and counting in cents.